Yuki wants to stop Claude Code users at her fintech startup from pointing a session at plugin code in a local folder or at a URL. She also knows that one team's launch script passes agent definitions and MCP configuration on the command line.

The managed setting for her goal is `disableSideloadFlags`:

```json
{
  "disableSideloadFlags": true
}
```

Claude Code then rejects `--plugin-dir` and `--plugin-url` at startup. The setting also keeps mods that Claude writes during a session from loading, a mod being a plugin that runs code inside Claude Code.

The launch script is affected, because the same setting rejects `--agents` and `--mcp-config`. Yuki should warn that team first. To test the policy, she runs `claude --plugin-dir ./any-mod`, which exits with a message starting `--plugin-dir is disabled by your organization's managed settings (disableSideloadFlags)`.